**Writing a runbook here. Exactly which failures will Anthropic's Ruby gem try again without being told to?**

By default, the Anthropic Ruby SDK for the Claude API retries these failures:

- connection errors
- timeouts
- 408 Request Timeout
- 409 Conflict
- 429 Too Many Requests
- 5xx server errors

Add one exception to the runbook. When a response carries an `x-should-retry` header, whose value is `true` or `false`, the SDK follows that header instead of the status code. A 429 or a 5xx response marked `x-should-retry: false` is therefore not retried, even though its status is on the list. The SDK makes up to two retries by default, for three attempts in all.